Network reachability settles how Anthropic obtains a Kubernetes cluster's signing keys (its JWKS) for Workload Identity Federation (WIF) with the Claude API. Take a self-managed cluster whose issuer is `https://kubernetes.default.svc.cluster.local`. The public internet cannot get to that address, so you paste the keys into the federation issuer and choose `"type": "inline"`. A different cluster, one that exposes its JWKS endpoint publicly over HTTPS on port 443, needs no pasted keys, and its issuer is registered with `"jwks": {"type": "discovery"}`.